Message threads on the Claude API serve long conversations by letting later calls send only new messages. Context editing, which clears older content on the server, and compaction, which summarizes history, are meant for those same conversations. Where a thread excludes a technique the workload needs, the thread and that technique are measured as alternatives. A substitute used in the excluded technique's place changes what the model reads, so recall has to be checked again on the application's eval.